An intern at a logistics firm has cloned a sample project for a Slack bot and faces two questions: how to create the agent on Anthropic's side, and how to start the local server.

For the Slack × Claude Managed Agents quickstart in anthropics/claude-quickstarts, there is one command for each, with provisioning run from the quickstart directory and requiring ant 2.0 or later:

```bash
ant apply --yes agents environments
bun run dev
```

The first command creates the agent from `agents/slack-assistant.md` and the environment from `environments/slack-assistant.yaml`. It records their IDs in `claude-lock.json`, which `src/resources.ts` reads. Running it again later pushes file edits onto the same resources, so the intern can adjust either file and re-run it. The second command, `bun run dev`, runs the server.